While moving an online-shop builder to Claude Opus 4.8, a developer reaches the longest part of the system prompt: paragraphs of design advice added to stop an earlier model from producing bland, interchangeable storefronts. He wonders whether all of it has to come along.

Users call those generic patterns the "AI slop" aesthetic. For earlier models, Anthropic recommended a lengthier prompt snippet against it in the [frontend-design skill](https://github.com/anthropics/claude-code/blob/main/plugins/frontend-design/skills/frontend-design/SKILL.md). Claude Opus 4.8 needs less frontend design prompting than previous models to avoid that look, and it generates distinctive, creative front ends from more minimal guidance.

The developer can cut the advice down to a short snippet. One caveat remains: Claude Opus 4.8 has its own persistent cream-and-serif house style, so getting variety still calls for a concrete design spec or for having the model propose options first.